**Q: Checking my notes on the Zoom Meetings API: registrant status changes are a PUT, but changing the registration questions is a PATCH. Did I get that right?**

You did. A registrant's status is updated with `PUT /meetings/{meetingId}/registrants/status`, whose operation ID (the call's name in Zoom's OpenAPI document) is `meetingRegistrantStatus`. Registration questions have their own path, `/meetings/{meetingId}/registrants/questions`, where `GET` lists them and `PATCH` updates them.

```
PUT   /meetings/{meetingId}/registrants/status      meetingRegistrantStatus
GET   /meetings/{meetingId}/registrants/questions   meetingRegistrantsQuestionsGet
PATCH /meetings/{meetingId}/registrants/questions   meetingRegistrantQuestionUpdate
```

The two question IDs differ in number: the `GET` ID uses the plurals "RegistrantsQuestions", and the `PATCH` ID uses the singulars "RegistrantQuestion". All three appear under the Invitation & Registration tag in the Meetings reference of the partner-built Zoom plugin for Claude, in anthropics/knowledge-work-plugins.